A support organization might want Claude for either of two tasks, and Claude Platform has a separate use-case guide for each. When the task is a chatbot that is intelligent, context-aware, and meant to enhance support interactions, the guide to read is the customer support agent guide. When the task is classifying support tickets and routing them at scale, the best practices are in the ticket routing guide.